A tool can be gone for Claude yet still be executable by the tool runner in Anthropic's Go SDK. This happens when the conversation begins with a `compaction` block, a summary standing in for earlier messages, that was produced somewhere else and whose `tool_changes` drops a tool you also hand to `NewToolRunner`. The API honors the removal on the model's side only, and the runner has no local refusal in place. The fix is an explicit call to `RemoveTools`, one of the tool-changing methods that need `inline-tools-2026-09-15` in `Betas`.

```go
runner.RemoveTools(dbQueryTool)
```